A developer at a logistics firm, Anneke, is sketching a system in which an AI agent answers questions about delivery data held in Zoho Analytics. Her sketch has the agent on one side and the analytics product on the other, with a gap between them that something has to fill.

The Zoho Analytics MCP Server (Beta) occupies that gap. The Zoho Analytics plugin listing in the Claude marketplace calls it a middleware solution, meaning software that sits between two other systems. According to the listing, it bridges the connection between AI agents and Zoho Analytics, and it provides data analysis capabilities through a unified interface. MCP in its name stands for Model Context Protocol, the standardized interface that the server implements so that AI models can interact with applications.

Anneke places the server in the middle of her sketch and notes beside it that it is in Beta.